Infrequent workloads are easy to overlook once an organization's IP allowlist (beta) is on. A report that runs weekly or a sync that runs daily deserves the same attention as an always-on service. In Claude Enterprise, people are part of the check: have users on each network verify that Claude opens. For applications and jobs, in Claude Platform or Claude Enterprise, add any missed address when you see a 403 response of type `permission_error`.